**I read that tags don't count as dimensions in Claude's usage endpoint, so stacking `tags.claude_apps` keys shouldn't affect my date range, right?**

Only part of that holds. On the beta endpoint `GET /v1/organizations/analytics/usage`, tags don't count toward the 5 dimensions that `group_by[]` allows, but they do affect the date-range limits, which can fall below the usual 31 days.

For those limits, a single `tags.claude_apps[<key>]` key counts as grouping by claude.ai Project. Placed beside `claude_project_id`, it needs daily time buckets or no buckets at all, which rules out a `time_bucket_width` of "1h" or "1m". Placed beside a Project tag (`tags.claude_project[<key>]`) or another `tags.claude_apps[<key>]` key, it counts as one more dimension for the date-range limits, while still staying outside the cap of 5 dimensions.